Halfway through the Claude Academy course on Claude with Amazon Bedrock, a career-changer named Marta wants her practice script to use the same model as the lessons. She needs the exact string to paste in.

The course examples run on Claude Haiku 4.5, addressed by its Amazon Bedrock inference profile ID, `us.anthropic.claude-haiku-4-5-20251001-v1:0`. An inference profile is an identifier that lets AWS route a request to a region where the model is hosted. The course keeps the string in a Python variable called `model_id` and hands it to the `modelId` parameter of the boto3 `converse` method:

```python
import boto3

client = boto3.client("bedrock-runtime", region_name="us-west-2")
model_id = "us.anthropic.claude-haiku-4-5-20251001-v1:0"

response = client.converse(
    modelId=model_id,
    messages=[{"role": "user", "content": [{"text": "What's 1+1?"}]}]
)
```

Marta can find profile IDs for other models in the Bedrock console under "Cross-region inference".